**`permissions.deny` for WebFetch and claude.ai upload tools in Claude Code**

`permissions.deny` is a managed settings key that restricts two routes by which session content can leave a machine running Claude Code. For the WebFetch tool, it pairs with `allowManagedPermissionRulesOnly`. For tools that upload to claude.ai, such as Artifact, it pairs with `enableArtifact`. Calls on either route show up in the same two OpenTelemetry events, `tool_decision` and `tool_result`.